Requests keep arriving at a chief of staff's desk from sales and HR: they have seen what the developers' AI can do and want it too. The choice is between building narrow tools for each department or giving everyone one general tool. Steve Klementowski, Cyera's VP of AI, explained how Cyera decided. The company wanted a general-purpose agentic tool so that people could solve their own workflows. He gave three reasons why expanding Claude to the whole company made the most sense: Cyera's technical teams were already heavy Claude users; Claude Code had started to leak into non-R&D groups, who saw its promise and were asking for it; and, although other tools existed, there was not much among them for business users.